Questions about how Model Context Protocol (MCP) servers are discovered, or how the registry schema is defined, are decided by the Registry WG, a working group that receives skill-distribution requirements from the Skills Over MCP WG. Because these matters concern organizing servers rather than the primitives such as Tools and Prompts, they lie outside the scope of the MCP Progressive Disclosure Working Group.